**Thirty-six kits, released 17 September 2026**

Thirty-six kits, each wrapping a single tool in an accelerated build, were released publicly on 17 September 2026. No maintenance is offered: the code is provided as-is, and by 27 October 2026 it was unchanged, according to Anthropic's Binder Gauntlet guide for miniprotein binder design. Anthropic's September 2026 research post at `https://www.anthropic.com/research/claude-uplifts-biomolecular-modeling` links to the release, which lives on GitHub as `anthropics/uplifting-biomolecular-modeling`.